**Question:** How long did the old and new Console addresses run in parallel after the rename?

**Answer:** From September 16, 2025 until January 12, 2026. The September rebrand turned Anthropic Console (console.anthropic.com) into Claude Console (platform.claude.com), and the announcement said the Console would be available at both URLs until January 12, 2026. After that date, console.anthropic.com would automatically redirect to platform.claude.com. The switch happened on schedule: on January 12, 2026 Anthropic confirmed the redirect and said that existing bookmarks and links would keep working through it. For new links, use platform.claude.com.